**Exact JSON Schema for HTTP-header-style data?**

*Terse request: raw schema, Claude structured outputs, header names unknown beforehand, string values.*

Use an array of pairs. Objects must set `additionalProperties` to `false`, so unknown names can't be object keys, and each name goes into a `key` property as data.

```json
{
  "type": "array",
  "items": {
    "type": "object",
    "properties": {
      "key": { "type": "string" },
      "value": { "type": "string" }
    },
    "required": ["key", "value"],
    "additionalProperties": false
  }
}
```

Each item is a closed object with two required strings, for example `{"key": "Accept", "value": "text/html"}`. If your code wants a dictionary, build it from the array after parsing. An object with no `properties` is not a substitute: the API accepts it, but Claude can only return `{}`.